A freelance translator named Tobiah has written a little agent that drafts first passes of product descriptions. He already pays for Claude each month and would rather not enter a card in a second place just to try the agent out.

If his subscription is Claude Max, Ultra, or Team, he does not have to. These plans include monthly API credits for the Claude Platform, and Anthropic's changelog entry of October 7, 2026 says what they are for: "you can now run apps and agents of your own without adding a payment method." The credits come with the plan, so the agent can run on them with no card added. To use them, Tobiah claims them by linking a Claude Console organization from his billing settings.